Claude Haiku 5.5 is what a bare request for "Haiku" means on Claude Platform: it is the current model of that line and the default when no version is named. It follows Claude Haiku 4.5 as that model's successor. Its role is to be fast and inexpensive on high-volume, latency-sensitive work. Typical tasks are classification, routing, extraction and sub-agent tasks.